The developer of a language-tutoring app wants to test, without making any network call, the Java code that adjusts each request on its way to Claude. He needs a small sample request to hand to his interceptor, the piece of code that handles requests before they are sent.

The Claude Java SDK's `HttpRequest` builder produces such a request. In the SDK release for Claude API version `2026-10-21`, the builder has to be given a base URL as well, because `build()` throws an `IllegalStateException` when there is none. A working GET request looks like this:

```java
HttpRequest request = HttpRequest.builder()
    .method(HttpMethod.GET)
    .baseUrl("https://api.anthropic.com")
    .build();
```

Older test helpers written for v2 may have skipped the `baseUrl` line, since v2 accepted its absence. Each of those helpers needs the line added.